**More consults, each shorter, at lower total cost**

A rise in consult count after you ask for brief advice does not by itself mean higher spending. Anthropic observed this pattern when testing a user-message request such as "Advisor: please keep your guidance under 80 words": the executor model called for advice more frequently, each answer was shorter, and the net cost was lower. For the best balance of cost and quality, combine that request with system-prompt instructions about call timing. The feature involved is Claude Platform's beta advisor tool, `advisor_20260301`.